Sofia already holds an open mcpdo connection to her analytics MCP server and wants to load-test it from a shell script. Her parser was written for the MCP Inspector CLI and looks for a `result` key, which it no longer finds.

`mcpdo tools/call --load` accepts every Inspector load flag except `--output` and `--load-workers`, but its JSON differs. With `--format json`, mcpdo prints the summary object itself, with no `{ "result": … }` envelope, and asks the daemon for no progress lines. Sofia's parser should read the fields at the top level.

The default, `--format text`, prints the same readable summary table as the CLI, with progress lines on stderr during the run.

For pass or fail, the script can check the exit status. A breached threshold or baseline exits `10` after the summary is printed, with the same envelope `code` that the CLI uses.